"We already pay for Modal. Do I have to work out the Claude integration from scratch?" asks a developer whose audio-transcription product runs its jobs there. She wants a Claude agent's commands to execute in the same place.

She has a guide to start from. Self-hosted sandboxes (beta) in Claude Managed Agents let a worker process on infrastructure you control run the agent's tool calls, and eleven providers publish their own guides for doing this on their platforms:

* AWS Lambda MicroVMs
* Blaxel
* Cloudflare
* Daytona
* E2B
* Fly.io
* GKE Agent Sandbox
* Modal
* Namespace
* Superserve
* Vercel

Modal is on the list, so its guide covers her case. A team whose platform is missing is not excluded, because a worker can be built on any sandboxing platform.